A travel-guide publisher has editors on three setups: one calls the Claude API directly, one works in AWS, and one in Google Cloud. All want an agent to refresh city pages weekly, and one asks whether last month's conversations will still exist.

Scheduled deployments in Claude Managed Agents start sessions on a cron schedule. They are offered on the Claude API, Claude Platform on AWS, and Claude Models on Google Cloud (Anthropic managed), in beta on all three, with the beta header `managed-agents-2026-04-01`.

Last month's transcripts remain unless someone removed them. Sessions are stateful resources, and their transcripts persist until they are deleted. The feature is not eligible for zero data retention (ZDR), with one exception: self-hosted Managed Agents under Legacy ZDR.